A developer at a language school finds that her bot process lingers after it has left a class. Her main thread is blocked in the event loop, and nothing tells it to finish.

The Zoom plugin's session-join example for the Zoom Video SDK on Linux solves this with a GLib timeout callback, registered through `g_timeout_add`. It asks the `BotDelegate`, the class that receives SDK events, whether it is still running; `onSessionLeave` sets that flag to false. If the bot has stopped, the callback quits the loop and returns `FALSE`, which removes the timeout source. Otherwise it returns `TRUE` and keeps checking.

```cpp
static gboolean glib_timeout_callback(gpointer data) {
    BotDelegate* del = static_cast<BotDelegate*>(data);
    if (!del->isRunning()) {
        g_main_loop_quit(g_loop);
        return FALSE;  // Remove this timeout source
    }
    return TRUE;  // Keep checking
}
```